Anthropic's Marketing plugin is installed in two steps from the command line. The first command adds the anthropics/knowledge-work-plugins repository as a plugin marketplace, and the second installs the plugin named `marketing` from that marketplace:

```bash
claude plugin marketplace add anthropics/knowledge-work-plugins
claude plugin install marketing@knowledge-work-plugins
```

In the install command, the plugin name comes before the `@` sign and the marketplace name, `knowledge-work-plugins`, comes after it.